One tool category and a three-sentence prompt are enough for a first run when building a custom agent in Anthropic's agent-sdk-workshop. There is no need to plan the whole design before running anything. Because `config.py` arrives as commented-out stubs, enabling that single tool category means uncommenting it. This small opening step is called "start minimal", and it begins the suggested approach for the workshop's Freeform ("Build Your Own") breakout.